**Glossary: Building Blocks in Anthropic's FDE Agent Playbook**

These terms are used as Anthropic's forward deployed engineering (FDE) team uses them in its December 7, 2026 playbook for taking agents to production.

**Agent runtime.** The runtime is the sandboxed environment where the agent runs and its tools execute. Isolation, credential handling, and network access must all be accounted for in its design.

**Critical errors.** This acceptance criterion is a short list of mistakes that the agent must never make or that must always be caught. It is agreed with risk and compliance.

**Day zero prototype.** Built in Step 06, it takes the standard operating procedure and the Agent Requirement Document (the requirements document produced by discovery) as the basis of the first agent spec. It brings together four core pieces: the system prompt, the skills that capture how the work is done, the tools that reach company systems, and the knowledge the agent draws on.

**Hillclimbing.** The team refines those same four pieces to improve the agent against its evals.

**MCP servers.** They connect an agent's tools to the company's systems. The FDE method lists every read and write that each step needs, groups them into servers (usually one for each source system), and designs tools around the agent's tasks rather than copying every API endpoint.

**Risk tiers.** Tiering the types of risk lets a team set an accuracy target for each tier.

**Supporting infrastructure.** Alongside the runtime, a platform must cover container lifecycle management, session state storage, and observability. Early investment in these components shortens production setup later.